**Practice exercise: is this model listed for on-demand compaction here?**

On-demand compaction lets an application ask Claude, through the `compaction` parameter, to summarize a conversation into a signed block. It is in beta on select models. For each pairing, decide whether the model is listed for the feature on that offering.

1. Claude Sonnet 4.6 on Microsoft Foundry (hosted on Azure)
2. Claude Opus 4.7 on Claude Models on Google Cloud (Google managed)
3. Claude Opus 5.6 on Microsoft Foundry (hosted on Azure)
4. Claude Mythos Preview on Microsoft Foundry (hosted on Anthropic)
5. Claude Haiku 5.5 on Claude Models on Google Cloud (Anthropic managed)

**Answers**

1. Not listed. Claude Sonnet 4.6 shares this pattern with Claude Opus 4.7 and Claude Opus 4.6: all three support the feature on the two Google Cloud offerings and on Microsoft Foundry (hosted on Anthropic), and none of them appears for the Azure-hosted offering.
2. Listed. Claude Opus 4.7 is covered on Google Cloud under either management option.
3. Not listed. The Opus models for Azure-hosted Foundry are Claude Opus 5.5, Claude Opus 5 and Claude Opus 4.8. To compact with Claude Opus 5.6 among these offerings, use Microsoft Foundry (hosted on Anthropic) or either Google Cloud offering.
4. Not listed. Claude Mythos Preview is absent from both Foundry lists and both Google Cloud lists, even though it is listed for the feature on the Claude API.
5. Listed. Claude Haiku 5.5 is supported on both Google Cloud offerings and both Foundry offerings, and no other Haiku model is listed for on-demand compaction on any of them.